Forward valuation in an S&P Global earnings preview needs four quarters of consensus mean EPS estimates per company. In the sample for ticker D, Q4_2025 (0.88), Q1_2026 (0.72), Q2_2026 (0.91) and Q3_2026 (1.05) add up to 3.56, and the latest price is divided by that total. The estimates come from `consensus-eps.csv`, the appendix names the quarters used, and any peer short of four forward quarters shows "n/a". This is how the `earnings-preview-single` skill calculates NTM (next twelve months) P/E.